So that each finding can be traced and acted on, every gap in a policy sweep is written up with where it came from, what is happening, what the privacy policy says now, and draft text. For an ADVISABLE gap the policy field holds a quote or "Silent". A REQUIRED gap shows a quote or "No coverage", adds a line on what is missing or inconsistent, and names the section that the suggested language goes in. These fields come from the sweep report template of the policy-monitor skill in the privacy-legal plugin, anthropics/claude-for-legal.